`keep` and a `trigger` expressed in `tool_uses` are two places where the `clear_tool_uses_20250919` strategy counts tool calls. Async tool calls that the application answered with `status: "running"` are left out of both counts. Such a call adds nothing toward `keep` and brings a `tool_uses` trigger no closer. The strategy, tool result clearing, belongs to context editing on the Claude API, a beta feature that requires the `context-management-2025-06-27` header.